Each part of an eval-backed effort to make a Claude app cheaper without losing quality has its own point of completion. Prompt rewriting and effort reduction are both measured against the noise band, the variation that the eval shows by itself. The walk across model and effort combinations ends on cost projections plus a quiet extension trigger. The search as a whole is settled by whether the closing joint confirm run passes its gates. Together these are the four stopping rules of the cost-reduction search: prompt rounds, effort, the model×effort walk, and overall.